The number of consultations per conversation decides whether caching the advisor model's transcript is worthwhile in the Claude API's advisor tool (beta). One or two calls lose money, since writing the cache outweighs what the reads save. Around three calls the costs even out, and further calls increase the gain. A coding agent on a long loop that checks in many times is a good fit, while a quick task is not. The switch is the `caching` field on the `advisor_20260301` tool definition:

```json
"caching": {"type": "ephemeral", "ttl": "5m"}
```